"I know what my agent should do, but I don't want to run the loop myself." For a developer in that position, Claude Platform offers a hosted product where Anthropic operates the agent loop and supplies a sandboxed container per session (per run) for the tools. If that same developer needs tools to execute on a worker of their own, a `self_hosted` environment covers it. The product is Claude Managed Agents.